Picture session A saving a preference to a memory store that session B, also running, has attached, with both in self-hosted Claude Managed Agents sandboxes (beta). B sees the change after A's worker has uploaded it and B's worker has synced too. That wait has no set length. To narrow the window in which B works from stale memories, accept a higher number of memory store requests and reduce the sync interval on `EnvironmentWorker`, which Python names `memory_sync_interval` (TypeScript `memorySyncIntervalMs`, Go `MemorySyncInterval`).